An engineer at a translation agency pastes the same list of client terminology preferences into every run of his agent. He would rather give the agent a folder where it can look things up and add what it learns.

The Claude API has a beta object for this, the `memory_store`. A memory store is a named container for agent memories, and it is scoped to a workspace. To let an agent use one, he attaches the store to a session through `resources[]`. The store is then mounted as a directory that the agent can both read and write, located under `/mnt/memory/`.

If he later wants to adjust the store's name, description or metadata, he calls `POST /v1/memory_stores/{memory_store_id}` with the store's ID, which has the form `memstore_...`.